A research coordinator at a US university opens Claude Desktop after the holidays and notices that her new sessions begin on a different model than they did in early December. Her department's third-party deployment gets its models from Amazon Bedrock, everyone signs in with AWS, and the administrator never specified a list of models.

That combination matches a change in Claude Desktop v19.39161.7 (2026-12-21). New Amazon Bedrock sessions in the US began starting on Opus 5.6 where people sign in with AWS and `inferenceModels`, the setting that lists models, is unset. If the department is content with Opus 5.6, nobody has to act. If it would rather decide for itself, the administrator lists the wanted models in `inferenceModels`.